**I'm assuming Claude Code's lua-lsp plugin covers a whole list of file types, like config formats and such. Right?**

No, the list is one item long. Under "Supported Extensions," the README for lua-lsp, the Lua language server plugin for Claude Code in Anthropic's anthropics/claude-plugins-official repository, names only `.lua`. The plugin provides code intelligence and diagnostics, and files ending in `.lua` are the ones it is documented to support. A file with any other extension falls outside the supported list in the lua-lsp README.